Ravi, a student with a new 64-bit laptop, searches the Start menu for PowerShell, clicks the first result, and pastes in the Claude Code install command. It fails with "Claude Code does not support 32-bit Windows", and he wonders whether he bought the wrong machine.

The laptop may be fine. Windows lists two PowerShell entries in the Start menu: `Windows PowerShell` and `Windows PowerShell (x86)`. The x86 entry runs as a 32-bit process, and it triggers this error even on a 64-bit machine.

What Claude Code requires is a 64-bit operating system. Ravi can confirm his by running `[Environment]::Is64BitOperatingSystem` in the window that showed the error. When that prints `True`, he closes the window, opens the entry without the x86 suffix, and installs again:

```powershell
irm https://claude.ai/install.ps1 | iex
```